`aws-external-anthropic` is the service name used when requests to Claude Platform on AWS are signed with SigV4, the AWS request-signing scheme. The same string begins the hostname of the service's endpoints, which follow this pattern:

```
https://aws-external-anthropic.{region}.api.aws/v1/...
```

The `{region}` placeholder stands for the AWS region that the client is configured with, through `AWS_REGION` or a constructor argument.